**We route some traffic to Claude Haiku 5.5 and some to Claude Sonnet 4.6. Do both medicine prompts deal with an upset user who asks about a drug's limit?**

No, only the Claude Haiku 5.5 version does. Anthropic's medication dosing block is a `<medical_guidance>` section for your system prompt, worded per model, and the Claude Haiku 5.5 text closes with this line:

```text
If someone mentions emotional distress or a difficult experience and asks about a medication's dose or limit, Claude should not provide the requested information and should instead address the underlying emotional distress.
```

The blocks for Claude Sonnet 4.6, Claude Sonnet 5.6, Claude Haiku 4.5 and the nine models that share one text (Claude Opus 5.5 and Claude Sonnet 5 among them) contain no such rule. Give each route its own model's full block, copied exactly as written.